**Which model and format a tool loop span reports**

The model that an OpenTelemetry trace shows for a whole Messages tool runner loop is taken from the loop's first request and stored in `gen_ai.request.model`. If the requests ask for JSON as the output format, `gen_ai.output.type` reads `json`; without that setting the attribute is left off. The operation is labeled `invoke_agent` in `gen_ai.operation.name`. These values belong to `anthropic.messages.tool_runner`, a span emitted by the Anthropic SDK.